**The log says `relay reports this tunnel at capacity`. How do I get another client onto our Claude Enterprise MCP tunnel?**

Free up a slot. Stop a tunnel client that you can do without, and keep the number of clients under the limit given in the tunnel maximums. With a Helm install, one way to do that is to reduce `gateway.replicaCount` in your values and apply the change.

Sometimes staying under the limit isn't possible. If a Helm install has to run right at the limit, change its rollout strategy. Also note that the tunnel client's `doctor` command passes all of its checks when the tunnel is at capacity, so the log line is your evidence here.